**Q: I've got issue types in TRES like `no_opposite_tx` and `circular_internal_sbxs` that I can't decode. What do those mean, and what about `ignored` and `result_was_rounded`?**

All four are financial issue types, problems TRES Finance detects during cost basis calculation. The tres-cost-basis skill in the TRES Finance plugin for Claude Code defines them this way:

- `no_opposite_tx`: an internal transfer has no matching counterpart.
- `circular_internal_sbxs`: there is a circular dependency in internal transfer matching.
- `ignored`: a sub-transaction was skipped, for example an internal transfer to the same account.
- `result_was_rounded`: minor rounding occurred during the calculation, and this type is low severity.

The `type` field of the `financialIssue` query returns these values as lowercase strings.